**Worked example: reading a Zoom Video SDK UI Toolkit configuration**

The ui-toolkit skill of the partner-built Zoom plugin, found in Anthropic's knowledge-work-plugins repository, gives this configuration object in its minimal example for the Zoom Video SDK UI Toolkit, a prebuilt web video interface:

```javascript
const config = {
  videoSDKJWT: "YOUR_JWT",
  sessionName: "test-session",
  userName: "User",
  featuresOptions: {
    video: { enable: true },
    audio: { enable: true }
  }
};

uitoolkit.joinSession(document.getElementById("container"), config);
```

The first three fields are the ones that session configuration requires: `videoSDKJWT`, `sessionName` and `userName`. The placeholder `"YOUR_JWT"` stands for a JSON Web Token generated on the server. Left out of the example are the two optional fields, `sessionPasscode` and `sessionIdleTimeoutMins`, along with the settings for debug mode, web endpoint and language.

The fourth field handles feature configuration. Here `featuresOptions` enables only video and audio, but the skill's feature configuration reaches further: audio/video options, chat, users, settings, virtual background, theme customization and view modes. Recording and captions belong to it too, and both are paid features.

Display behavior can also be handled through method calls, using the toolkit's three control methods. To switch the view mode, the app calls `changeViewType()`. To mirror the user's self video, it calls `mirrorVideo()`. The third method, `isSupportCustomLayout()`, checks device support. View modes therefore appear in two places, once as a topic of feature configuration and once as something `changeViewType()` switches.